**`list_cost` reports whole cents**

`list_cost`, shown on a Claude Managed Agents (beta) session and on its events, expresses spend at public list rates in whole cents, rounded to the nearest cent. Budget enforcement doesn't use that rounded number. It works from the exact, unrounded total, so the reported figure can sit up to half a cent above or below the amount being enforced.